**How to stream a long thinking request from Claude Opus 5.6 or Claude Sonnet 5.6**

These steps are for an application that calls the Claude API with thinking, the reasoning Claude does before it answers, and that needs to stay connected and show activity during a long request.

1. **Stream the request.** A large `max_tokens` value, the limit on thinking and text together, can lead the Claude SDK to refuse a non-streaming call. The SDK can do this when the request could run longer than 10 minutes, and each SDK has its own threshold. Use streaming, then collect the final message with the SDK's helper.

2. **Fix the timers.** A stream can time out while Claude thinks. Reset your client's timer on every event, and do the same for a proxy if it is the one timing out. Raising the timeout is the alternative.

3. **Expect summaries late.** On Claude Opus 5.6 and Claude Sonnet 5.6, each thinking summary arrives after the reasoning ends. No request setting changes this timing, so keep the stream open while you wait.

4. **Choose something to show in the meantime.** Two beta features cover the wait:
   - For a sign of progress, stream an estimated token count.
   - For a view of what Claude is working on, request thinking titles in place of summaries by setting `display` to `"titles"` in the `thinking` parameter.

5. **Handle missing titles.** Titles go only to streaming requests, and some thinking blocks get no title even then. Build the interface so that an untitled block doesn't break it.